A deployment of MCP tunnels on Claude Platform, which are in research preview, can show a config file at `/etc/mcp-gateway/config.yaml` and Helm values under `gateway.config.*`, while the image, the Compose service and the Helm container are all named `mcp-proxy`. These do not indicate a gateway and a separate proxy. `mcp-gateway` and `mcp-proxy` are aliases for a single part, which routes requests to your MCP servers by hostname and whose canonical name is the proxy.